# Design note: a standing regulatory workflow in Claude Cowork

**Goal.** An applicability brief, which says what a regulation changes and what the company must do by when, should already be in progress when a final rule arrives.

**Standards live in a custom skill.** After one brief has been drafted and Claude has been told the team's jurisdictions and memo format, the user asks Claude to save the task as a skill named `/applicability-brief`. The user reviews it, saves it if Claude hasn't, and can share it with teammates for a consistent structure.

**Repetition comes from a scheduled task.** Create `Regulatory/Watch` next to `Regulatory/EU-AI-Act` and give Claude access to `Regulatory`. Then open **Scheduled** in the sidebar, or ask Claude:

```
Set up a scheduled task for weekdays at 9am: check Regulatory/Watch for any new file, run /applicability-brief on it against our product descriptions and policies in Regulatory/EU-AI-Act, and write the applicability brief and action table to a subfolder named for the regulation.
```

**Constraint.** For the task to use folders on the user's computer, that computer must stay on and awake, with the Claude desktop app open.

**Monitoring is a separate layer.** The scheduled task acts on regulations that someone adds to the watch folder. Watching regulatory feeds is the job of the Regulatory Legal plugin, one of twelve practice-area plugins for legal teams. It also diffs new rules against the policy library, tracks comment deadlines and open gaps, and writes a team digest.

**Citations come from a connector.** A connector links Claude to an outside tool. Connecting CoCounsel Legal (Thomson Reuters) grounds the brief in authoritative content, with citations a reviewer can verify.